A yoga studio's booking app has created Zoom classes on an instructor's behalf for weeks. One morning it can no longer renew her access, and Marcus, the freelancer who maintains it, sees the number 4735 in the response.

According to the token lifecycle guide in the OAuth skill of the partner-built Zoom plugin (part of Anthropic's knowledge-work-plugins repository), error 4735 is "Invalid refresh token". A refresh token lets an app obtain new access tokens without asking the user again. The error means that token expired or was rotated. Its lifetime varies, with about 90 days common for some user-based flows, and Zoom rotates it on every refresh: each refresh returns a new refresh token and invalidates the old one.

For 4735, the guide says the user must re-authorize, so the instructor has to approve the app again.